A legal operations manager is about to roll out a new way of recording case developments and wants to know exactly which files get touched when an attorney logs one.

In the litigation-legal plugin of anthropics/claude-for-legal, the `/matter-update` skill gives Claude a fixed sequence. First, Claude confirms that the matter's slug, its identifier, exists both in `~/.claude/plugins/config/claude-for-legal/litigation-legal/matters/` and in `_log.yaml`. Next it prompts for the event type, the date (today by default), a summary, and any log field updates such as a risk change, status change, next deadline shift or materiality reclassification. It then appends a dated entry to `matters/[slug]/history.md`. After that it updates `_log.yaml`, setting `last_updated` to today and applying the field changes. The last step is to confirm.